**Q: What does the Microsoft Dataverse plugin in the Claude marketplace actually cover?**

The Microsoft Dataverse plugin, listed in the Claude plugin marketplace on claude.com, is a plugin for coding agents. Its listing names eight areas of coverage: record CRUD (creating, reading, updating and deleting records), bulk data operations, advanced queries, schema and metadata, administration, security, environment management, and solution lifecycle. The plugin handles this work through three kinds of workflow, namely MCP, CLI and SDK. Its scope therefore runs from single-record changes and large data jobs to the structural and administrative side of Dataverse.